**Which columns must be nullable when storing local sessions**

A database schema for Compliance API local sessions, the Claude Enterprise sessions run on users' machines, has to allow an empty email and an empty workspace. The email in `user.email_address` turns `null` once the account is deleted, or once the person is no longer a member of any organization readable by the key. A session not associated with a workspace has `null` in `workspace_id`. The user column that is always filled, even for deleted accounts, is `user.id`, which makes it the dependable identifier.